**Once the draft is done, my understanding is that sending it to the directors and chasing signatures stays with us, not the `/written-consent` skill. Is that so?**

Yes, both jobs stay on your side. The `/written-consent` skill in the corporate-legal plugin of Anthropic's claude-for-legal repository does not circulate the consent. Its output is for the attorney, who reviews it and sends it through their own process. Nor does the skill track signatures as they come back. The signatory checklist it produces is only a starting point, and signature tracking is done manually or handled by your document management process.